Dmitri added a counter to `hello-tabs`, his Claude Code mod (a plugin that draws a pane), with this JavaScript line:

```javascript
const count = atom({ plugin: 'hello-tabs', key: 'count' }, 0)
```

He runs `claude plugin validate` before sharing the plugin, and it fails with `hello-tabs.count is not declared`. The variable is plainly in his module, so the message puzzles him.

The message is about a different file. `atom` names a value in `$.state`, the reactive state that lasts for a session, and every `$.state` value that the mod uses must be declared in its type declaration file. That's the file named by the manifest's `types` field, here `hello-tabs/types/index.d.ts`. Adding `count` under the plugin's name fixes it:

```typescript
declare module 'claude-code' {
  interface PluginState {
    'hello-tabs': {
      tab: 'one' | 'two'
      count: number
    }
  }
}
```

Each new `atom` needs its own entry there.